"Who has access," the setting in a Claude artifact's Share menu, has three options on Team and Enterprise plans: "Only people invited," "Anyone at [your organization's name]," and "Anyone with the link." Before you've added anyone, it shows "Only you." The "Anyone with the link" option is available only when External sharing is on or when an Owner has allowed that particular artifact individually. If it appears grayed out, ask an Owner or Primary Owner.